**What the Month End Closer plugin contains**

The Month End Closer plugin in the Claude marketplace includes five skills: `accrual-schedule`, `audit-xls`, `roll-forward`, `variance-commentary` and `xlsx-author`. Alongside them it includes `month-end-closer`, which runs the close itself for an entity. The skills each handle one task, such as building a schedule, auditing a spreadsheet, writing commentary or producing a file.